To keep a plugin out of Claude's Slack sessions, delete it from pipeline lists, from each Bundle, and from any other spot where it was attached; sessions that are mid-run might still retain it. Switching its installation settings to `not_available`, or narrowing it to a group of members, isn't enough, as a Claude Tag Bundle can go on loading it regardless. Bundles are managed through the Claude Tag API, in beta for Claude Enterprise organizations.